**Keep the refusal and its retry in one workspace**

Consider a service that sends first attempts from workspace A and fallback retries from workspace B. With fallback credit (beta, `fallback-credit-2026-07-01`), a credit token that arrived with a refusal in A has to be redeemed from A. A retry that carries it from B receives this 400 `invalid_request_error` from the Claude API:

```text
fallback_credit_token: does not belong to this workspace
```

Moving the retry back to workspace A corrects the problem. Amazon Bedrock and Claude Models on Google Cloud (Google managed) tie the token to the caller identity, since workspaces don't exist on them.